**Can a single Claude Code plugin command use a script, an agent and a skill all at once, and when would I want that?**

It can. The command-development skill in the plugin-dev plugin (its reference file `plugin-features-reference.md` in `anthropics/claude-plugins-official`) calls these multi-component plugin commands: slash commands that coordinate several plugin components in one command. The components in its example are a plugin script, a plugin agent, a plugin skill and a plugin template, whose outputs are combined into one report.

The reference gives the use case as "Complex workflows leveraging multiple plugin capabilities." A comprehensive code review is the workflow it uses to illustrate the pattern, because each stage of the review draws on a different part of the plugin.